The volunteer treasurer of a community foundation has been asked to bring a shortlist of candidate funds to the next committee meeting. She has no names in mind yet, only criteria: modest costs, a reasonable size and a tolerable level of risk.

Starting from criteria is what the `fund-screener` skill in the Morningstar plugin for Claude is for. It is used when screening funds or ETFs, and it covers six kinds of criteria: Morningstar category, ratings, fees, assets, returns and risk. The treasurer's concerns correspond to three of them, namely fees, assets and risk.

She adds the Morningstar plugin to Claude and asks for a screen of funds or ETFs, stating the Morningstar category she is interested in and the fee, asset and risk conditions her committee cares about. Ratings and returns are available as further criteria.